A used-car pricing bot in Python quits halfway through some lookups. Its hand-written Claude API loop continues only when Claude requests a tool, and it saves just the text of each reply.

A manual agentic loop keeps going while `stop_reason` is `tool_use` or `pause_turn`, plus `compaction` if `pause_after_compaction` is set. Tools run only at `tool_use`. The full `response.content` of those turns is appended, which preserves the `tool_use` blocks.

```python
for _ in range(10):  # the app's own cap
    response = client.messages.create(
        model="claude-opus-5-6", max_tokens=16000, messages=messages, tools=tools
    )
    if response.stop_reason not in ("tool_use", "pause_turn"):
        break
    messages.append({"role": "assistant", "content": response.content})
    if response.stop_reason == "tool_use":
        messages.append({"role": "user", "content": run_tools(response.content)})
```

`run_tools` is the app's helper, and every `tool_result` it builds needs the matching `tool_use_id`. A `pause_turn` means a server-side tool loop hit its iteration limit, so the request is resent without an extra user message.